**Which system prompt an unrecognized model name gets in Claude Code**

Having "sonnet" or "haiku" inside a model name stopped making a difference for unrecognized names on November 20, 2026. With version 2.1.330, Claude Code began using its shorter system prompt for those names too, matching what it does for other names it doesn't recognize. Someone who wants the full system prompt regardless of model can ask for it through an environment variable, `CLAUDE_CODE_SIMPLE_SYSTEM_PROMPT`, with the value `0`:

```bash
CLAUDE_CODE_SIMPLE_SYSTEM_PROMPT=0 claude
```